**Q: Can I hook a tool up to Claude Tag for one private group only?**

Yes. A tool can be connected to a single private channel alone, in the same way that tools are connected to a public channel. Two limits then apply. First, only that channel's members can have Claude use the tool; from any other channel or DM, Claude behaves as if the tool does not exist. Second, Claude works through an account created for it and can do only what that account is allowed to do, which is kept to the least access the work needs. Anything that account can read is available to every member of the channel through Claude, so keep the member list tight.